**Q: Claude Code says "2.1.285 or later is required for your organization." Can I just switch models to get around it, like with the unsupported-model error?**

No, you have to update Claude Code before you continue. This is the organization-wide wording of the 400 error `claude_code_version_too_old`, and switching models is a workaround only for the per-model wording. The message looks like this:

```text
API Error: 400 Claude Code 2.1.285 or later is required for your organization. You're on 2.1.240.
```

It goes on to suggest running `claude update` or updating the Claude desktop app, and asking your IT team for the required version if they manage updates. An earlier wording, `Claude Code ... is older than the minimum version required by your organization's policy`, is the same error with the same fix.